Putting a schema definition in the API request is one way a developer can fix the shape of Claude's response; defining tool specifications, which the output then follows automatically, is the other. These two paths, JSON and tools, are the two ways Anthropic describes for using structured outputs, the Claude Developer Platform feature it launched for Claude Sonnet 4.5 and Claude Opus 4.1.